**Q: Can you show me some sample prompts for WisdomAI in Claude? I don't know how to phrase things.**

The WisdomAI plugin's Claude marketplace listing pairs each use with an example prompt. Three of them are:

- For querying governed business data: "How did Q3 net revenue track against plan in EMEA?"
- For tracing an answer to its definitions and sources: "Which definition of net revenue was used, and what data did it come from?"
- For seeing what is available to you: "What data do I have access to, and which metrics are defined for finance?"

All three are ordinary business questions in plain language. The first asks for a result, the second asks where a result came from, and the third asks which data and metrics the person asking can use.